**Q: What changed in Claude's voice mode in July 2026?**

On July 23, 2026, Anthropic announced an update to voice mode, the feature of the Claude apps that lets you speak with Claude out loud instead of typing. The update brought three changes. Voice mode began running on Claude Opus, Claude Sonnet and Claude Haiku. It gained the ability to reach tools that the user has connected to Claude, such as Gmail and Slack. It also began speaking many more languages. Anthropic published the announcement under the title "Think through hard problems in voice mode."